"I turned off internet access with one line," said the developer of a genealogy app's agent, which arranges family-tree notes that users upload. His colleague pointed out that the line covered searching alone.

The built-in toolset of Claude Managed Agents (beta), declared as `agent_toolset_20260401`, has two distinct web tools: `web_fetch` and `web_search`. Each takes its own entry in `configs`, the array of per-tool exceptions, so turning both off requires two objects:

```json
"configs": [
  { "name": "web_fetch", "enabled": false },
  { "name": "web_search", "enabled": false }
]
```

Either tool should get `"enabled": true` only when the agent's job, as described, needs the web. Arranging uploaded notes does not, and a general-purpose or open-ended job also stays off. If the app later adds a task that involves looking up records online, the relevant entry can be set to true. The configuration is part of the `POST /v1/agents` body, sent with `anthropic-beta: managed-agents-2026-04-01`.